`serverCard` is the MCP Inspector catalog field that records where an imported server's Server Card came from. It has two shapes. `{ "kind": "url", "cardUrl" }` points to a card by URL, and `{ "kind": "inline", "catalogUrl", "identifier" }` points to a card that is inline in a catalog. Only this origin is recorded, and the Inspector does not store the card itself.